Before metered billing applied to an eligible new user's Claude Code and Claude Cowork usage, a $1,000 credit was drawn down first under a promotion for usage-based Claude Enterprise plans. That credit covered those two products only, and only the recipient's own usage, so it did not pay for a colleague's. These rules belonged to the Claude Enterprise per-seat activation credits, which Anthropic announced on June 2, 2026.